Building a workflow in a low-code automation tool, Diego reached a form with empty rows for HTTP headers. His goal is to grant colleagues' requests for higher Claude spending caps, and he isn't sure how to pass his key.

For the Claude API's Approve Spend Limit Increase Request endpoint, the example call carries three headers:

```
Authorization: Bearer $ANTHROPIC_API_KEY
Content-Type: application/json
anthropic-version: 2026-10-21
```

The first authenticates the call by sending the API key as a bearer token. `Content-Type: application/json` matches the JSON body, such as `{"amount": "50000", "period": "monthly"}`. The `anthropic-version` header is an optional string on this endpoint, and the example sets it to `2026-10-21`. Diego fills in those rows, substitutes his key, and points the step at `POST https://api.anthropic.com/v1/organizations/spend_limit_increase_requests/{spend_limit_increase_request_id}/approve` with the pending request's ID in the path.